**How to go from a page check to recurring work with Botify MCP**

Botify MCP is a Claude marketplace plugin, found on claude.com under the tagline "AI search visibility, from insight to action". It makes a user's Botify GEO and SEO data available in Claude. The steps below follow the path that the plugin's listing describes for work on a site's pages.

1. **Add the plugin.** The listing carries an "Add to Claude" link.
2. **Check reach.** Find out which pages AI bots reach. The listing names three kinds of input for this check: your crawler, your log files and your Google Search Console data.
3. **Draft in Claude.** Page optimizations are written in Claude.
4. **Deploy from Botify.** Once drafted, the optimizations are deployed from Botify.
5. **Automate.** For work that recurs, the listing points to AI workflows.

Two groups of tool names in the plugin are easy to recognize by prefix. Five tools start with `html_`: they are `html_fetch`, `html_grep`, `html_structured_data`, `html_code_executor` and `html_pageworkers_preview`. Another four start with `batch_`: they are `batch_run`, `batch_sample`, `batch_status` and `batch_cancel`. Together these HTML and batch tools account for nine entries in Botify MCP's tool list.